**Does `*.example.com` include `example.com` in Claude Tag?**

*Also, can I paste a full URL like `https://example.com:443/docs` as the host?*

No to both. In a domain entry for the Claude Tag API (beta, Claude Enterprise organizations only), a host can't contain a scheme, port or path. Ports go in `ports` and paths go in `path_patterns`. A host takes one of three forms:

- `example.com` matches exactly that host.
- `*.example.com` matches every host below it, however deeply nested, but excludes `example.com` itself.
- `*` matches every host, and is usable only as the sole host of an allow entry.

To cover a domain along with its subdomains, put both forms in the list:

```json
{"hosts": ["example.com", "*.example.com"]}
```